**`.get()` for one field, brackets for another: typo?**

I inherited Python code for Claude's computer use tool (`computer_toolset_20260801`). It reads `tool_input.get("coordinate")` but `tool_input["text"]`, and I'm itching to make both use brackets.

**Answer:** Leave the `.get()` in place. The `left_click` member's `coordinate` is optional. When Claude omits it, the click happens wherever the cursor already is, so `.get()` yields `None` and the handler branches on that. The `type` member's text comes from `tool_input["text"]`.

```python
def click(coordinate=None):
    if coordinate is None:
        return "clicked at current cursor"
    x, y = coordinate
    return f"clicked at ({x}, {y})"


def type_text(text):
    return f"typed: {text}"


def handle_computer_action(name, tool_input):
    match name:
        case "left_click":
            return click(tool_input.get("coordinate"))
        case "type":
            return type_text(tool_input["text"])
    raise ValueError(f"Unknown or unimplemented member: {name}")
```

These handlers are placeholders that only return text, so real ones must also perform the input.